A PHP project adding tool use on the Messages API has no need for Java documentation about Claude Managed Agents (beta), so Claude does not read it. Language, surface, and task together decide which parts of the `claude-api` Agent Skill's documentation get loaded, and the rest stays out of context. This way of keeping context efficient, by loading only relevant material instead of everything at once, is called progressive disclosure.